**What happens to my prompt cache at the moment of compaction?**

*Q: Before turning on automatic summarization in the Claude Messages API, I'd like to understand the caching side effects. What gets written to the cache when it kicks in?*

A: The summary always gets written. Threshold compaction (beta, `compact-2026-01-12`) replaces older turns with a generated summary once input tokens hit the trigger, and that summary is content the prompt cache hasn't held before, so it needs a cache write. The side effect to watch is the system prompt. If you have no additional cache breakpoints, the compaction also invalidates a cached system prompt, and it must be cached again together with the summary even though its text is unchanged. Placing a `cache_control` breakpoint at the end of the system prompt prevents that.